An airline crew-planning assistant carries descriptions of about five hundred callable actions, though two of them do nearly all the work. Its developer assumed that, with repeated context cached, the unused descriptions were effectively free.

They still cost money. In Anthropic's triage test of August 19, 2026 on Claude Sonnet 5, with prompt caching on, loading every tool definition raised run cost from $0.55 at 7 tools to $1.02 at 502, although none of the added tools was called.

Tool search on Claude Platform addresses this. The developer keeps the two everyday tools loaded and marks the other definitions `defer_loading`, which places them behind tool search. In the same test, that setup cost $0.55 to $0.56 per run at every size from 7 to 502 tools, 45% less at 502. No run used tool search or a deferred tool, so the figures measure only the cost of carrying unused definitions.